Retagging a group of GoHighLevel contacts, or giving them a different owner, city or source, touches many records in one step. MakeBox AI's Claude plugin Contact Manager for GoHighLevel handles such edits by displaying the old values and the new ones up front and applying them once they are approved. This work, which also applies to a single contact, belongs to the skill `change-many-contacts`.